An engineer at a logistics company writes internal tools in Rust. His route-summary service calls Claude through the `anthropic` crate, and his next job is a small command-line utility for administrative work on the company's Claude account. He started by assembling those HTTP requests by hand, because he assumed that the SDK left this area out.

The Anthropic Rust SDK does support the Admin API of Claude Platform, as an opt-in. It sits behind a Cargo feature, a named switch that turns on an optional part of a crate, and the feature is called `admin`. One command enables it:

```bash
cargo add anthropic --features admin
```

With `admin` on, the utility can reach the Admin API through the SDK in place of the handwritten requests. The Rust SDK is in beta, so minor releases before version 1.0 can include breaking changes.